Getting JSON without a lead-in like "Here's the JSON you requested: {...}" had two routes in Anthropic's guidance of November 10, 2025. Chat users could approximate the result by writing "Output only valid JSON with no preamble. Begin your response with an opening brace." API users could place this entry last in the `messages` list, after the user message, so that the model carried on from the brace:

```
{"role": "assistant", "content": "{"}
```

The API method was prefilling, as presented in the article "Best practices for prompt engineering for 2026."